**Q: We feed huge documents to Claude Opus 5 and cache short prompts. Do those limits shrink on Claude Fable 5.2, and must we rewrite the integration?**

The limits stay the same. Claude Fable 5.2 keeps the 1M token context window, the 128k max output tokens, and the 512-token prompt caching minimum that you have on Claude Opus 5. Mid-conversation system messages carry over too.

Your integration keeps its shape, because Claude Fable 5.2 follows the same Messages API and tool use patterns as Claude Opus 5. The restrictions on prefill and on sampling parameters also remain, so the move doesn't lift them. Some differences still need code changes: for example, `thinking: {type: "disabled"}` and forced `tool_choice` (`any` or `tool`) both return a 400 error on Claude Fable 5.2.